Kenji is supervising an overnight translation batch. One implementer reaches a pointer whose ownership has no recorded decision, and Kenji wants to know whether the work should halt until morning.

Under the rulebook template of Anthropic's Claude Code Migration Kit, `templates/RULEBOOK.md`, it should continue. Gap decisions such as lifetimes, ownership and nullability are looked up in `migration/inventory.tsv`, which holds one row per site. A site missing from that file is an inventory bug, and the implementer does three things: flag it, apply the UNKNOWN rule, and keep moving.

The UNKNOWN rule means translating to the most conservative representation the target language offers and marking the spot `TODO(port):` with the open question. The template's reasoning is "UNKNOWN is an answer; a stalled batch is not." The greppable marker also queues the question for later steps.